**Q: My launch script passes a tool allowlist to Claude Code, and now Code Mode is unavailable because of "this launch's tool options." Which tool am I missing?**

Most likely `REPL`, the tool that runs the JavaScript Claude writes in Code Mode, Claude Code's experimental feature for making tool calls from code. When the reason includes `this launch's tool options`, go through these items:

- Start without `--restricted`.
- Add `REPL` to `--tools`.
- Remove `REPL` from `--disallowedTools`.
- Remove `REPL` from your `deny` rules.

Then start a new session. One side effect of keeping the allowlist: if you pass tool names to `--tools`, Claude may wait for long-running code rather than run it in the background. For background code, start a new session in auto mode without that flag.